`ant beta:sessions connect`, the `ant` CLI command that attaches to a Claude Managed Agents session, needs an interactive terminal. The one exception is `--web`, which serves the session viewer to a browser. Scripts should use two other commands instead: `ant beta:sessions:events stream` to receive a session's events and `ant beta:sessions:events send` to post events to it.